Model support for the text editor tool, Claude Platform's Anthropic-defined tool for viewing and modifying text files, spans these model IDs: claude-fable-5-2, claude-mythos-5-2, claude-fable-5-1, claude-mythos-5-1, claude-fable-5, claude-mythos-5, claude-mythos-preview, claude-opus-5-6, claude-opus-5-5, claude-opus-5, claude-sonnet-5-6, claude-sonnet-5-5, claude-sonnet-5, claude-haiku-5-5, claude-haiku-4-5-20251001, claude-opus-4-8, claude-opus-4-7, claude-opus-4-6, claude-sonnet-4-6 and claude-opus-4-5-20251101. Any of them can be named as the `model` of a Messages API request that includes the tool.